When Claude Sonnet 5.6 refuses an MCP server name partway through a conversation, the rename reaches three places: the `mcp_servers` entry, the `tools` entry, and `server_name` in each replayed `mcp_tool_use` block. Changing those blocks alters earlier turns, which returns an error by default on this model. For the rest of that conversation, have the API drop the failing thinking blocks: include the `thinking-binding-controls-2026-08-01` beta header, and under `thinking.block_binding` set `prefix_mismatch_behavior` to `"drop_block"`.